# How a Historical Number Becomes a Projection: A Sequence

Task 2 of the initiating-coverage skill, in Anthropic's anthropics/financial-services repository, moves data from filings to forecasts in stages.

**Stage one: measure the past.** For a public company, Claude calculates a "Historical Metrics" sheet from the extracted statements. It shows year-over-year revenue growth and the gross, EBITDA, operating and net margins. It shows free cash flow, defined as cash from operations (CFO) less CapEx, and FCF margin. It also gives ROIC, approximated as NOPAT divided by Invested Capital, the Debt/Equity ratio, and the current ratio, which is Current Assets over Current Liabilities.

**Stage two: load the actuals.** Between three and five years of results go straight into the model's Income Statement, Cash Flow Statement and Balance Sheet tabs. Historical years occupy columns, and projected years come after them.

**Stage three: read the trends.** Claude works out revenue CAGR, margin progression, OpEx leverage, working capital patterns and CapEx as a percentage of revenue. These trends inform the projection assumptions.

**Stage four: enter the assumptions.** A note in Step 1 places assumptions directly in each tab as blue text inputs rather than in a separate tab. Blue belongs to the color code the skill calls industry standard, where it marks hardcoded inputs a user can change. Black marks formulas and calculations, green marks links to other sheets, and red marks errors or flags to resolve.

**Stage five: let formulas carry the result.** All numbers flow from assumptions, so one changed input updates the whole model. The skill forbids circular references, wants named ranges on key cells, asks for simple and auditable formulas, and calls for comments on complex calculations.